The signing algorithm constraint in Workload Identity Federation on Claude Platform limits how an identity provider may sign the JWTs that workloads exchange for Anthropic access tokens. Only asymmetric algorithms from the RSA and ECDSA families pass: RS256, RS384, RS512, PS256, PS384, PS512, ES256, ES384 and ES512. Anthropic rejects the HMAC algorithms `HS256`, `HS384` and `HS512`, and it also rejects tokens whose algorithm is `none`.